A small company is retiring its meeting-notes product, which ran on Claude Platform with the company's own encryption key. The developer handling the shutdown plans to revoke the key and asks whether records from Anthropic's automated safety scans become unreadable at that point.

They remain readable. For customers using customer-managed encryption keys (CMEK), safety screening metadata is retained under Anthropic-managed encryption, so it stays readable after key revocation.

What the category contains matters for her shutdown notes. Safety screening metadata consists of records derived from Anthropic's automated safety scans, such as pattern identifiers and match indicators. It is not conversation content, so the text of the meeting notes sent to the model doesn't belong to this category. She can record that revoking the CMEK key leaves this scan-derived metadata readable under Anthropic-managed encryption.